**Withdrawing a plugin does not free up a submission**

Taking a plugin out of review for Anthropic's directory gives nothing back to the developer's submission allowance. A developer who submits a plugin through the developer portal at claude.ai/directory/manage and then selects **Withdraw submission** sees the entry vanish from their list, but that submission remains counted. The cap it counts against is the limit of 10 submissions per 24 hours.